Every Tuesday, Kenji, an account manager, starts a fresh Claude Cowork session to prepare for the same client and explains the account background and his preferences all over again. He keeps a text file of that explanation just to paste it in. Since he preps calls regularly, a project fits better. In Claude Cowork, he already has a working folder, the single folder on his machine that holds the mutual action plan, his notes and the proposal, which Claude reads from and writes prep sheets to. He creates a project from that folder. The account context, his instructions and memory then stay attached, so they are in place when he prepares the next call with that client.